**Q: A colleague told me the GitLab connector in Claude Tag won't do anything until we install a plugin too. We don't seem to have one. Are we stuck?**

Your colleague is mistaken, because the GitLab connector works without the plugin. The plugin is an addition: if your organization's plugin library includes a GitLab plugin, add it in the places where GitLab applies. It lets Claude know how to call the GitLab API and supplies ready-made workflows. If your library has no such plugin, the connector with its personal access token still gives Claude access to GitLab through the API.